**Should I alert when an expected Security posture event never shows up?**

*I had the idea of raising an alarm if our SIEM sees no attestation activity for a control after we think it changed. Seems like a neat way to catch gaps?*

Avoid that design. Build Security posture detection rules that fire on an activity you stored, and never on a missing one. Silence is ambiguous for two reasons. The activity may be late and still on its way, or the change may be one that the Compliance API Activity Feed does not record at all. An absence rule can't tell those cases apart from a real problem. If your goal is to find mismatches, compare the activities you stored with the current Security posture results as a separate check.